**Our agent has to look at dashboard screenshots during its sessions. Leadership hasn't chosen a cloud yet. If we use Claude Managed Agents, which hosts keep image input available, and do any of them limit how we send the files?**

Four platforms offer vision (image input) in Claude Managed Agents, each for all models: the Claude API, Claude Platform on AWS, Claude Models on Google Cloud (Anthropic managed), and Amazon Bedrock.

Amazon Bedrock is the only one of the four with a source restriction. An agent there takes images as base64 data only, so URL references and Files API `file_id` references are out. The other three carry no such restriction. Amazon Bedrock (bedrock-runtime), Claude Models on Google Cloud (Google managed), and Microsoft Foundry list vision for the Messages API alone, so leave them off the shortlist for this agent.